So that a teacher can tell which dimension of science learning they are watching for, each look-for (a named student behavior) starts with its dimension as a prefix. The dimensions are the Science and Engineering Practice, the Disciplinary Core Idea and the Crosscutting Concept. This prefixing rule applies to the observation template produced for science lessons by `k12-lesson-plan-creation`, an agent skill in Anthropic's GitHub repository anthropics/k12-teacher-skills.